# Leaked MCP tunnel credentials in Claude Enterprise: triggers, roles and triage

An MCP tunnel in Claude Enterprise involves two kinds of token, and the tunnel's page lists them separately. Clusters and hosts use connect tokens to stay connected. A setup token lets its holder add or revoke a certificate authority (CA) on the tunnel. A copied connect token is dangerous because the person holding it could take requests intended for your MCP servers.

## What counts as a leak

Two situations call for the leak response. The first is finding a connect token or a setup token somewhere that other people can read it. The second is suspecting that someone made a copy. Suspicion alone is enough to begin.

## Who acts

The work is split between two people. An Owner, meaning someone with the Owner or Primary Owner role, starts immediately on the tunnel's page. That page opens from **Organization settings > Tunnels** in claude.ai, at claude.ai/admin-settings/tunnels. Any step that isn't assigned to the Owner belongs to the engineer who runs the tunnel stack.

## Choosing the response

Two checks, made in this order, determine which procedure to follow:

1. Look at the tunnel's page for a **Beta** badge, a **Beta token**, or a missing **Connect tokens** section. Any one of these sends you to the response for a research preview tunnel.
2. Consider how much could be exposed. If both kinds of token are at risk, or anything else such as stored keys, a host or an Owner's account, check whether to respond to a compromise.

The leaked-token procedure handles a single kind of exposed token. It has three stages: revoking the token, checking the certificates and tokens, and deploying new connect tokens. The third stage is needed only when the leaked token was a connect token.